A manual edit on the Users page of the Claude for Government admin portal may not last. An owner can change someone's role or seat tier there, even to **Unassigned**, and find it replaced after the next reconciliation pass. Changes meant to stick belong in group mappings or in the directory itself, because connected directory provisioning acts as the source of truth.